**Q: If a topic from class has never shown up on any of my professor's past exams, the law-student plugin's exam-forecast skill will tell me to skip it, yes?**

No. The exam-forecast skill in Anthropic's claude-for-legal law-student plugin treats this as an absent pattern worth noting, and its guidance for topics covered in class but never tested on past exams is "don't skip these, but don't weight them heavily either". The skill notes a second kind of absent pattern that runs the other way: topics tested on past exams that are missing from your current syllabus. Those, it says, are "probably not coming back".